**`client.Beta.Deployments.Pause` and `Unpause` (Anthropic Go SDK)**

`Pause` and `Unpause` are a pair of beta methods on `client.Beta.Deployments`. `Pause` takes a `deploymentID` and an `anthropic.BetaDeploymentPauseParams` value and sends POST /v1/deployments/{deployment_id}/pause. `Unpause` takes a `deploymentID` and an `anthropic.BetaDeploymentUnpauseParams` value and sends POST /v1/deployments/{deployment_id}/unpause. The Anthropic Go SDK returns `*anthropic.BetaManagedAgentsDeployment` and an error from either call.

```go
// pauseParams:   anthropic.BetaDeploymentPauseParams
// unpauseParams: anthropic.BetaDeploymentUnpauseParams
paused, err := client.Beta.Deployments.Pause(ctx, deploymentID, pauseParams)
unpaused, err := client.Beta.Deployments.Unpause(ctx, deploymentID, unpauseParams)
```